Which record counts if an AI assistant starts helping with compliance work? Helen, chief operating officer of a payroll startup, asks this before approving a new tool, because she does not want two competing versions of where the company stands.

The marketplace listing of the Vanta plugin for Claude addresses the division of roles. According to the listing, Vanta remains the source of truth, while Claude acts as an orchestrator for security and compliance workflows. On that description, the authoritative record stays in Vanta, and Claude coordinates the work around it.

In practice, Helen's staff install the plugin and can then do three things without leaving where they work: ask Claude about their compliance status, understand which tests need attention, and draft infrastructure fixes. A request in plain language, for example "Summarize our gaps ahead of the audit", is how they use it.